`client.messages.parse()` in the Python and TypeScript SDKs can raise a JSON error when you use structured outputs with Claude Sonnet 5.6, so catch it. Move to the latest version of your SDK as part of the migration. Also retry 429 and 529 errors, which the Claude API can return when it compiles a JSON output schema.